Everything at a bike-rental company is provisioned by script, including the Azure Container Apps service that summarizes repair reports with Claude. Its platform engineer wants the exact record that tells Anthropic to trust tokens from the company's Microsoft Entra tenant, without clicking through a console.

That record is a federation issuer, part of Workload Identity Federation, and its values can be sent to the Admin API. For managed identity v2.0 tokens they look like this:

```json
{
  "name": "azure-prod-tenant",
  "issuer_url": "https://login.microsoftonline.com/<TENANT_ID>/v2.0",
  "jwks": { "type": "discovery" },
  "max_jwt_lifetime_seconds": 86400
}
```

`issuer_url` holds the tenant ID and must match the token's `iss` claim exactly. Discovery mode works because Entra publishes an OpenID Connect discovery document at that URL. The `86400` covers managed identity tokens, which can span 24 hours; it also keeps a leaked token exchangeable for longer.